An engineer at a logistics company is upgrading an integration to a newer Model Context Protocol (MCP) specification revision. He has been comparing schema definitions by hand to work out which capabilities are gone, and he worries about missing one.

The MCP Feature Lifecycle and Deprecation policy makes that comparison unnecessary, because every removal of a specification feature is written down in two places. The first is the specification changelog, under its standing "Removed" heading. The second is the deprecated registry, the single list of all features in a Deprecated or Removed state. He can read the "Removed" entries, then cross-check them in the registry, which also holds each feature's migration path. One caution applies: removal from the specification does not oblige an SDK to drop the feature, since each SDK follows its own revision-support policy.